Elena's parser loops over the record of where each channel setting came from, reads a `type` from every entry, and crashes on exactly one of them.

The shape of `sources` in Claude Tag's Get Slack Channel endpoint (`GET /v1/organizations/claude_tag/slack_channels/{id}`, beta, Claude API) explains the crash. This object names the settings level each value comes from. In the example response it has one member per setting: `enabled`, `environment_id`, `guest_policy`, `instructions`, `model` and `reply_mode`. Five of them are single objects, but `sources.instructions` is an array of such objects:

```json
"model": { "slack_channel_id": "slack_channel_id", "type": "slack_channel" },
"instructions": [
  { "slack_channel_id": "slack_channel_id", "type": "slack_channel" }
]
```

Elena's fix is to iterate over `sources.instructions` as a list and read the other five members directly.